The jurisdiction-rule gate is a step in the `bar-prep-questions` skill of the law-student plugin in Anthropic's claude-for-legal repository. It applies when two conditions both hold. The student's jurisdiction must have a state-specific component, such as CA, LA, the NY Law Exam, the FL state essay or VA. The subject must also be one where majority and state rules diverge: Evidence, PR, Civ Pro or Criminal. The gate then tells Claude to ask whether the session is UBE/majority-rule (UBE being the Uniform Bar Exam), state-specific or mixed, and says: "Do not silently default."